**Curious newcomer: Will tutorials written for the plain `Anthropic()` client still make sense if I'm on Claude Models on Google Cloud (Anthropic managed)? Or are the methods all renamed?**

They still apply. Only the construction step is specific to the platform; once the client exists, you call it as you would `Anthropic()`. In Python, with the beta `AnthropicGoogleCloud` client:

```python
from anthropic import AnthropicGoogleCloud

client = AnthropicGoogleCloud()
client.messages.create(...)
```

Beta namespaces such as `client.beta.sessions.*` are reached the same way. The caveat is availability: Claude Models on Google Cloud (Anthropic managed) has per-feature limits, so a method shown in a tutorial isn't automatically supported on this platform. Confirm that the feature is available here before you build on it.